Which production day does a morning plant pulse report on? An explicit date wins. With no date given, the `Production day` in the plant context is taken; if the context names none, the choice falls to the latest day that the plan, output and downtime exports all cover. Either way the engine states which it used. The explicit date goes in `--day` of `pulse_compute.py`, from the morning-plant-pulse skill in Anthropic's Claude for Manufacturing plugin:

```
python3 -I ../scripts/pulse_compute.py --exports exports --out pulse-output --day 2026-08-31
```

The other optional flags are `--profile`, `--rates`, `--diagnoses`, `--manifest`, `--run-time` and `--tz`.